**Reconstructing one Workflow tool run from Claude Code events**

To rebuild the API requests and tool results of a single Workflow tool run, take the run identifier from the Workflow tool result and filter Claude Code's OpenTelemetry events by it. Agents that belong to the run put the same identifier, which begins with `wf_`, on the API and tool events they emit. Query events rather than metrics, since metrics never carry it. The attribute to filter on is `workflow.run_id`.